**Decision guide: SDK, `ant` CLI, or cURL for the Claude Tag API**

Claude Enterprise organizations, and only those, can call the beta Claude Tag API to manage Claude Tag in Slack. Claude Tag belongs to claude.ai rather than to the Claude Console, and it is separate from Claude Platform organizations, workspaces, and API usage. Three kinds of client reach the API.

**Choose an SDK for application code.** It adds `anthropic-version` and `anthropic-beta` without any work from you. The entry point depends on the language:

| Language | Entry point |
| --- | --- |
| Python | `client.beta.organization.claude_tag` |
| TypeScript | `client.beta.organization.claudeTag` |
| C#, Go | `client.Beta.Organization.ClaudeTag` |
| Java | `client.beta().organization().claudeTag()` |
| PHP | `$client->beta->organization->claudeTag` |
| Rust | `client.beta().organization().claude_tag()` |

Some SDKs also respell fields. The channel identifier `slack_channel_id` and the Slack workspace identifier `slack_workspace_id` become `slackChannelId` and `slackWorkspaceId` in Java, `slackChannelID` and `slackWorkspaceID` in PHP, and `SlackChannelID` and `SlackWorkspaceID` in both C# and Go.

**Choose the `ant` CLI for work at a terminal.** Its commands live under `ant beta:organization:claude-tag`, and it handles the same two headers automatically.

**Choose cURL when you want to write the HTTP request yourself.** The headers are then your job. Three are needed each time:

```
x-api-key: <your key>
anthropic-version: 2026-10-21
anthropic-beta: experimental-claude-tag-2026-10-21
```

When the request has a JSON body, `content-type: application/json` joins them.

The practical difference is who maintains the version and beta headers: the SDK and the CLI send them for you, while a cURL script must carry both values explicitly.